The instructions for a game studio's lore assistant are scattered. Some sit in a prompt set in code, and the rest live in several `CLAUDE.md` files at different folder levels. The studio built the assistant on the Claude Agent SDK and wants to know where all this text belongs after moving to Claude Managed Agents (beta).

Managed Agents replaces both the SDK's `system_prompt` option (`systemPrompt` in TypeScript) and the `CLAUDE.md` hierarchy with one `system` string on the agent. The team gathers the guidance it wants to keep into that single value. In Python:

```python
agent = client.beta.agents.create(
    name="lore-agent",
    model="claude-opus-5-6",
    system="You answer questions about our game's lore. Keep answers short.",
)
```

The field name varies by SDK language: it is `System` in C# and Go, and `system_` in Ruby.